**Can I start a Claude Team plan with my Gmail address?**

I freelance with two colleagues and we all use Gmail. Is that enough to set up a Claude Team plan?

Not for the person who creates the account. The creator of a Claude Team plan has to sign up with a business email address, and public domains such as @gmail.com, @yahoo.com and @hotmail.com are rejected for that role. The restriction is narrower for everyone else: you can add those public domains as permitted domains for other members of your organization. In your case, one of you needs a business address to create the Team, and that person can then permit @gmail.com so the other two can be invited.